# Interactive Connectors in Claude: Questions from Team and Enterprise Owners

Interactive connectors are Claude connectors that show a live app, such as a project board, inside a conversation.

**Does someone have to switch them on?**
No. After a user connects and authenticates a connector that has the "Interactive" badge in the Connectors Directory, its interactive elements are on by default and appear when relevant. No additional setup is needed.

**Do they get broader access than the connector?**
They use the same permissions granted when the tool was connected.

**What can Claude do inside one?**
A user can type a request in the conversation input to modify something, refine a result or navigate elsewhere, and Claude updates the interface. Claude is limited to the actions the connector's developer has made available, and users approve those actions the same way they approve any connector's actions.

**How are the in-chat views isolated?**
They run in sandboxed iframes under strict Content Security Policies. The interface and Claude communicate only through auditable JSON-RPC messaging. Servers have to predeclare the external domains they need, and the host can review HTML content before it renders.

**Who is responsible for what appears?**
For a third-party interactive connector, the connector's developer provides it and is responsible for the content shown.

**Can a member buy something through one?**
No. Purchases through a connector's in-chat views aren't supported.

**Can we keep the connector but remove the interface?**
Yes. Team and Enterprise owners can disable the specific tool calls that render interactive connectors in Organization settings > Connectors, and text-based tool functionality continues normally. Members on those plans ask their owner for this change, while individual users disable specific connector tools from the "Search and tools" menu in a conversation.